Members of a Claude for Government tenant can be locked out even when every required step of the tenant setup wizard is complete. One cause is a missing connection to the identity provider: members can't sign in before single sign-on is connected, and the wizard doesn't count that step as required. A tenant administrator in this situation should complete **Connect single sign-on**, then use **Test sign-in** on the Single sign-on step to check that it works.